**Creating a Claude client without passing the key in code**

A Python program can create an Anthropic client with an empty argument list when the API key is already in the environment. One way to get it there is to write `ANTHROPIC_API_KEY=your_key_here` in a `.env` file and load the file with python-dotenv before constructing the client:

```python
import anthropic
from dotenv import load_dotenv

load_dotenv()
claude_client = anthropic.Anthropic()
```

The client then picks the key up from the environment. The Claude Cookbook recipe "Tool search with embeddings" configures its `claude_client` this way.